**Glossary: terms behind the enum cleanup in Claude API version `2026-10-21`**

**One-value field.** A field that can hold only a single value, such as the `Type` of a Managed Agents text block. Earlier Claude SDKs gave each required field of this kind its own enum type with one member.

**Constant.** What a required one-value field becomes in the C#, Go, Java, PHP, and Ruby SDKs for API version `2026-10-21`. The enum types are deleted, and the JSON sent and read by the SDK is identical to before.

**Affected resources.** In C# SDK v13 and Go SDK v2, nearly every removed enum was the `Type` of a beta resource: Agents, Deployments, Deployment Runs, Dreams, Environments, Memory Stores, Sessions, User Profiles, and Vaults. C# keeps them under `Anthropic.Models.Beta`, and Go reaches them through `client.Beta`.

**`JsonElement`.** The C# v13 type of these properties. The constructor fills in the value, which is how `TextBlockParam.Type` already behaved.

**`shared/constant`.** The Go package that supplies the v2 type for these fields, again matching the existing `TextBlockParam.Type`.

**Optional field.** The exception to the cleanup, because an optional field retains its enum. Examples are `BetaManagedAgentsGlobToolConfigParams.Type` in C# and `BetaManagedAgentsBashToolConfigParams.Type` in Go.

**Renamed enum.** One of two surviving C# enums for optional properties whose name changed between v12 and v13. `BetaManagedAgentsBashToolConfigParamsType` became `Anthropic.Models.Beta.Agents.Type`, and `BetaPackagesType` became `Anthropic.Models.Beta.Environments.Type`.

**`--type`.** The one flag of the `ant` CLI touched by the change. On `ant beta:sessions:resources add`, `file` is its only permitted value, so v2 makes the flag optional and sends `file` automatically. A command that still passes `--type file` runs as before.